An equity analyst has installed the research tools from Claude for Financial Services and wants Claude to reach her firm's market data and document store. She searches the equity-research plugin for the connection settings and finds no central list there.

What she needs are connectors. In the anthropics/financial-services repository, connectors are MCP (Model Context Protocol) servers that wire Claude to a firm's data: terminals, research platforms and document stores. All of them are centralized in the core financial-analysis plugin and shared across the other plugins. They live in one file:

```
plugins/vertical-plugins/financial-analysis/.mcp.json
```

So she should install the core plugin, which in Claude Code is done with:

```bash
claude plugin install financial-analysis@claude-for-financial-services
```

One condition applies: MCP access may require a subscription or API key from the provider, so she should check what her firm holds.